**For our product FAQ on ZDR, can I write that nothing about an eligible customer is kept?**

That wording would overstate the coverage. Zero data retention (ZDR) that you offer to end customers on Claude is the retention treatment for eligible customers' requests, on the models that your terms cover. It doesn't cover the user profiles themselves, meaning the profiles whose IDs you send on those requests. For how Anthropic handles them, read Anthropic's page "What a user profile contains and how Anthropic uses it".

One more limit is worth stating in the FAQ: if an end customer serves Claude to their own customers, only that end customer's internal use can get ZDR.